# Moving a coding agent to a newer Claude model, step by step

A model upgrade on Claude Platform is a good moment to revisit the prompt, the effort level and the output cap. The figures below come from Anthropic's tests, and each should be confirmed on your own tasks.

1. **Test the new model before switching.** Upgrades cost up to 40% less on typical workloads and up to 87% less per solved task on a coding benchmark. Two upgrades cost more in some tests, however. Quality held on SWE-bench Pro and Terminal-Bench 3 and improved for most upgrades there, while Claude Fable 5.2 scored lower on one research benchmark.

2. **Audit the prompt against the model you now run.** This saved 14% on both upgrades Anthropic tested. Neither lost quality, one gained, and runs were faster because they took fewer tool rounds.

3. **Sweep the effort levels.** Effort trades score for cost and speed. On long coding tasks, `medium` was about 30% to 52% cheaper than `high`, and `low` was about two thirds cheaper. The penalty reached 34 points for some tasks and models, against 3.3 points on one research agent.

4. **Escalate only what fails.** If tests identify failed tasks, run at lower effort and retry those tasks at higher effort. This came in about 40% below running everything at `high`, with the same pass rate or slightly better. Failed tasks wait for a second attempt.

5. **Request shorter answers.** Output tokens fell 39% and cost about 13%, with faster responses and no quality cost.

6. **Try a higher `max_tokens`.** This output cap is a quality lever that saves nothing. At 64,000, cost per solved task did not rise, one coding benchmark solved up to 57 points more tasks, and another showed no gain.